**`propagation` option in the Anthropic SDK**

`propagation` controls whether the Anthropic SDK sends OpenTelemetry trace context and baggage headers with its requests. It is on by default and available in every SDK except C#. Turning it off stops those headers, while the SDK still emits spans:

```bash
ANTHROPIC_OPEN_TELEMETRY_PROPAGATION=false
```

One case for doing so is HTTP client instrumentation that already sends the headers. In Go the option is `option.WithOpenTelemetryPropagation()`, and in Rust it is `OpenTelemetry::propagation()`.